Amara has installed several plugins in Claude Code and written a few skills herself. Claude followed review instructions she didn't recognize, and she has been searching folders by hand to work out where they originated.

A Claude Code mod can report the origin. A mod registers hooks, which are JavaScript event handlers, and the `skill.prompt` event covers a skill's text. Inside that hook, `e.pluginName` and `e.path` tell which plugin or file the skill came from. This hook logs them and passes the event on unchanged by returning `next(e)`:

```javascript
on('skill.prompt', async ($, e, next) => {
  $.ui.log('skill from ' + e.pluginName + ' at ' + e.path)
  return next(e)
})
```

`$.ui.log` writes a dim line in the transcript. Both fields require Claude Code v2.1.299 or later, so Amara checks her version first.